Two maintainers of a newly approved Model Context Protocol (MCP) group spent a weekend working out how to get a repository, set its permissions, and put a small site online under a project domain, copying what they could from another group. The MCP Infrastructure Working Group, which builds the project's shared infrastructure and automation, has initial deliverables aimed at this work. It is to automate group setup and routine repository administration, and to provide shared workflows for hosting, deployment, DNS, and supporting resources. Supporting resources means compute, storage, credentials, and other infrastructure that MCP needs. Group setup applies to approved MCP groups. Infrastructure for individuals, companies, or third-party MCP deployments is out of scope, and so is website content, which means the words on the site remain the maintainers' job.